Settings on a fallback entry are applied to the request, and the result has to be valid for the entry's model. With the Claude API's server-side fallback beta, where `fallbacks` lists models that take over after a refusal, an invalid result gets a 400 error naming the entry and the overridden field. Edit that field on the entry according to the explanation at the end of the message:

```text
the effective fallback request for '{entry}' is invalid with `fallbacks[].{field}` overridden: {reason}
```